A weather tool for Claude might need a mandatory location string and an optional unit that is either `celsius` or `fahrenheit`. Under the Claude API Ruby SDK's tool runner (beta), the first is written with `required` and the type `String`, the second with `optional` and `Anthropic::InputSchema::EnumOf`, each described by `doc:`. These declarations belong in a subclass of `Anthropic::BaseModel`, which the tool class then names in `input_schema`.

```ruby
class GetWeatherInput < Anthropic::BaseModel
  required :location, String, doc: "The city and state, e.g. San Francisco, CA"
  optional :unit, Anthropic::InputSchema::EnumOf["celsius", "fahrenheit"], doc: "Temperature unit"
end

class GetWeather < Anthropic::BaseTool
  doc "Get the current weather in a given location"
  input_schema GetWeatherInput

  def call(input)
    JSON.generate({temperature: "20°C", condition: "Sunny"})
  end
end
```